**Multi-cloud shop here: Microsoft Foundry, Google Cloud and AWS. Where can we resume stopped Claude turns, and does anything differ on a cloud platform?**

All three clouds are covered. Resumable Messages, the feature that continues a stopped turn with a resumption token, is in beta on these platforms:

- Claude API
- Microsoft Foundry
- Claude Models on Google Cloud, both Anthropic managed and Google managed
- Claude Platform on AWS
- Amazon Bedrock, except in AWS GovCloud
- Amazon Bedrock (`bedrock-runtime`), through InvokeModel only and also not in AWS GovCloud

A cloud platform request still has to send the beta header `resumption-2026-10-08`, in the way that beta features are sent on that platform. Watch the payload size too: the resumption token counts toward the request size limit of the platform that you are calling.